**Context editing and the memory tool together**

Context editing and the memory tool (`memory_20250818`) are complementary Claude API features for long sessions. Context editing clears short-term content, namely old thinking blocks (`clear_thinking_20251015`) and old tool results (`clear_tool_uses_20250919`), to save tokens. The memory tool keeps files that this clearing leaves intact. Those files persist across sessions, and Claude can still query them afterward. In the Claude Cookbook demo for Claude Sonnet 4.6 (May 22, 2025, both features in beta), `/memories/review.md` was still present after thinking turns had been cleared.